# Porting guide: cwc-long-running-agents patterns on the Agent SDK

For developers on the Agent SDK, the anthropics/cwc-long-running-agents repository serves as a pattern reference. According to its README, the shell hooks translate one-to-one to `PreToolUse`/`Stop` callbacks. Each of the three quality-loop primitives has a listed SDK counterpart.

**Default-FAIL contract.** Every criterion starts `false`, and the agent cannot mark it passing without first opening evidence. The Claude Code example pairs `hooks/track-read.sh` with `hooks/verify-gate.sh` and is hook-enforced. On the SDK, a `PreToolUse` callback takes that role.

**Fresh-context evaluator.** Grading is done by a separate subagent, `agents/evaluator.md`, which lacks Write/Edit tools and works from a context window that never saw the build. The developer invokes it; no hook does. The SDK equivalent that the README lists is `evaluator_optimizer.ipynb`, a notebook in the claude-cookbooks repo.

**Agent-maintained handoff.** So that the next session picks up cleanly, the agent keeps its own progress notes and commits to git. In Claude Code this rests on `CLAUDE.md` and `hooks/commit-on-stop.sh`, with convention as the main enforcement and the hook as a backstop. The SDK version is a system prompt plus a `Stop` callback.

**Starting points.** To scaffold an SDK agent from inside Claude Code, the README suggests installing the `agent-sdk-dev` plugin and asking Claude to build an agent that implements whichever primitives the developer wants. Those who prefer a hand-written start are pointed to the autonomous-coding quickstart or the agent-sdk-workshop curriculum.